A travel-newsletter company runs two Claude agents. One looks up and reads online event listings, and the other is an all-round helper for whatever staff ask. The developer must decide which one gets internet lookups. In Claude Managed Agents (beta `managed-agents-2026-04-01`), the `agent_toolset_20260401` toolset switches individual tools through its `configs` array, where each entry has a `name` and an `enabled` flag.

Set `web_fetch` and `web_search` to `"enabled": true` only when the job as described needs the web. The listings agent qualifies, so its `tools` entry on `POST /v1/agents` is:

```json
{
  "type": "agent_toolset_20260401",
  "default_config": { "permission_policy": { "type": "auto" } },
  "configs": [
    { "name": "web_fetch", "enabled": true },
    { "name": "web_search", "enabled": true }
  ]
}
```

The all-round helper has a general-purpose, open-ended job, so both flags stay `false` for it.